The Archera connector for Claude handles commitment plans for AWS, Azure and Google Cloud. Users can build plans, compare them, edit them and apply them. Four plan types are named: Recommended, Balanced, High Savings and Agent-Built. Beyond working with plans, the connector lets users model renewals and exchanges of their cloud commitments.